`/build-connector` and `/build-agent` extend the month-end close in Claude for Small Business. If a POS (point-of-sale) system has no connector, the owner types `/build-connector` or asks "connect my POS", and Claude reaches the system through Zapier or builds a connector. Typing `/build-agent` or asking "make this part of the close" takes an adjustment the bookkeeper makes by hand and turns it into a saved step in next month's close.